To use PowerShell as a Claude Code tool on Linux or macOS, as of release 2.1.111, a user needs `pwsh` on PATH and an environment variable set to `1`. Windows differed, because the tool was rolling out there progressively and the variable served to opt in or opt out. The variable that governs the PowerShell tool on all three systems is `CLAUDE_CODE_USE_POWERSHELL_TOOL`.